**Code review: the `details_to_extract` list for a Claude sublease summarizer (Python)**

A developer building a searchable database of sublease agreements with Claude submitted this first draft:

```python
details_to_extract = [
    "Parties",
    "Property",
    "Rent",
]
```

**On the goal.** The use case suits Claude. It can automatically extract and categorize metadata from legal documents, including the parties involved, dates, contract terms and specific clauses, and searchable databases are among the uses where that helps most, along with contract management and compliance checks.

**On the shape.** A Python list of strings named `details_to_extract` is a good pattern. The entries could say more, though. In the fuller form, each string names a category and then spells out its sub-items in parentheses, so "Parties" becomes the sublessor, sublessee and original lessor.

**On coverage.** The draft skips responsibilities, consent and notices, and special provisions, and "Rent" says nothing about the term. An example list for subleases covers six categories:

```python
details_to_extract = [
    "Parties involved (sublessor, sublessee, and original lessor)",
    "Property details (address, description, and permitted use)",
    "Term and rent (start date, end date, monthly rent, and security deposit)",
    "Responsibilities (utilities, maintenance, and repairs)",
    "Consent and notices (landlord's consent, and notice requirements)",
    "Special provisions (furniture, parking, and subletting restrictions)",
]
```

**On checking the output.** Two success criteria are a natural fit for reviewing the extracted values. Factual correctness is met when the summary reflects the agreement's facts, legal concepts and key points accurately, such as the right monthly rent. Legal precision is met when the terminology is right and any reference to a statute, case or regulation is correct and in line with legal standards.